A print shop's order agent does four slow things: it converts artwork in the shell, asks a shipping MCP server for rates, runs a preflight check through an SDK helper, and waits for a press operator's answer. The developer needs to know how long each may take.

Under async tools in Claude Managed Agents (beta, header `managed-agents-2026-04-01`), calls keep their time limits:

- `bash`: about 5 minutes.
- MCP tools: about 4 minutes, or about 5 if the MCP server keeps streaming its response. The limit changes for a call that becomes an MCP Task.
- Other tools run by `EnvironmentWorker` or the session tool runner: 325 seconds in the latest SDK version.
- Custom tool calls that your code answers without either helper: no time limit of their own.

The operator's answer fits the last kind, provided the shop's own code answers the call directly.